**How `mcpdo` avoids talking to an impostor daemon**

A process that listens on the socket or pipe of the `mcpdod` daemon while pretending to be it gets no data from the experimental MCP Inspector client `mcpdo`. The client sends nothing until the daemon proves possession of the daemon token. A daemon left running from a release older than this check fails it too, and `mcpdo daemon stop` has no way to reach it, so you end it with `pkill mcpdod` (on Windows, through Task Manager). That failure is reported as `daemon_unverified`.